The `stop_reason` field of a Messages API response carries the value `"refusal"` when Claude Haiku 5.5's safety classifiers decline a request. Because Claude Haiku 5.5 has no server-side fallback, dealing with that outcome is left to the calling code. Any project migrating from an earlier Haiku model should add handling for a response containing this field and value:

```json
{ "stop_reason": "refusal" }
```